**Q: Registry policy is deployed, one machine still refuses WSL sessions in Claude Desktop. Where's the reason logged?**

In `main.log`. On the affected Windows device, open **Help > Troubleshooting > Show Logs in File Explorer** in Claude Desktop. That command saves a copy of the app's log folder to Downloads. Open `main.log` in the copy and search for this text:

```
[wslPolicyGate] denying WSL session
```

The reason for the denial comes right after it in parentheses, for example `(cli-file-present)`. While you're checking, confirm that `disableWslSessions` is set to `false` (`REG_SZ`) or `0` (`REG_DWORD`) under `HKLM\SOFTWARE\Policies\Claude` rather than HKCU, and that Claude Desktop is v1.19367.0 or later, since enabling WSL sessions on managed devices requires both.